**Q: Do Hume AI and Anthropic have anything in common beyond one using the other's models?**

Hume founder Alan Cowen says they do. In Anthropic's case study on Hume AI, he described the two as "mission-driven, research-based companies with strong scientific cultures and a long-term focus on AI alignment." The case study adds that both are committed to research-driven development and to responsible AI that prioritizes human wellbeing. It also states a shared aim: to ensure that as voice AI becomes ubiquitous, it optimizes for human wellbeing and builds genuine trust with users.